**Q: We want to hand out gift cards, and some of our participants will be kids. How much detail about payment does the NIH/FDA protocol template in Anthropic's Clinical Trial Protocol skill want?**

If participants are compensated or given incentives such as vouchers or gift cards, Section 5.5 of the template asks you to describe the amount, form and timing in relation to study activities. Both financial and non-financial incentives should be included. You also describe who receives the incentive when it is not the participant. For minors, state whether the minor or the parent/guardian gets it. For incapacitated adults, state whether payment goes to the participant or to a legally authorized representative or guardian.